Three manufacturers that use a maintenance-scheduling app have asked whether Claude can serve them without their data being retained. The app's founder assumed she would vouch for them herself, but Anthropic has told her company that its customers must apply to Anthropic directly.

That puts her on Claude Platform's end-customer application path for zero data retention (ZDR) on Covered Models. "End customers" is the term for her customers, and the path is meant for companies that Anthropic has told to work this way. She sends each manufacturer an enrollment link, and the manufacturer uses it to apply in the Verification Portal at portal.anthropic.com. Anthropic reviews every application individually. Because a review can take several weeks, she should tell the manufacturers not to expect an answer within days.